**`tool_result` blocks for text that others can edit**

A `tool_result` block, the part of a Claude API user message that returns a tool's output, is the only place for text that the user wouldn't expect Claude to trust. Examples are stored memory and an `AGENTS.md` or `CLAUDE.md` file that other people can edit. The rule covers the first version of the text as well as later ones, and its reason is indirect prompt injection. Keep such text out of system messages, out of the text of user messages, and, in new conversations, out of the top-level `system` prompt.